**The `X-Accel-Buffering: no` header**

`X-Accel-Buffering: no` is an HTTP response header that instructs reverse proxies such as nginx to disable response buffering. Model Context Protocol (MCP) servers on Streamable HTTP, revision 2026-07-28, SHOULD include it when initiating a Server-Sent Events (SSE) stream:

```
X-Accel-Buffering: no
```

With it, events reach clients immediately. Without it, proxies may accumulate messages before sending them, which adds latency and can break the real-time nature of SSE communication.